**Why Claude refuses a connector's file URL**

A file URL that points to an IP address, to a storage or CDN host that another company shares among all its customers, or to any unapproved host is one Claude rejects during a file transfer (built on an experimental MCP extension). The exception is the MCP server's own host: Claude can fetch files there, and it can send files there with `include` credentials. Routing all files through the server doesn't remove the need for Anthropic's approval, because every Claude connector that transfers files must have one or more approved hosts.